Before a force push, an `rm -rf`, or another risky shell command goes ahead in Claude Code, it can be held while you see what it would change and pick between a proceed button and a cancel button. Anthropic's sample mod for this is `blast-radius`. Mods are plugins that change how Claude Code looks and behaves; this one is unsupported, lives in `claude-code-playground`, and runs with the user's permissions.